Ask which parts of serving a self-hosted Claude Managed Agents (beta) session you want to write yourself; the Python, TypeScript and Go SDKs each have a matching helper.

* None of polling, setup or tool runs: `EnvironmentWorker`, the fit for most cases.
* The handling of each claimed session, for example starting a sandbox for it: `work.poller()` (TypeScript: `new WorkPoller()`; Go: `environments.NewWorkPoller()`).
* Claiming the work, leaving only one session's tools to run from a session ID and tool list: `client.beta.sessions.events.tool_runner()` (TypeScript: `client.beta.sessions.events.toolRunner()`; Go: `client.Beta.Sessions.Events.NewToolRunner()`).